**Q: My team is developing a medical device. I assumed the Clinical Trial Protocol skill in anthropics/healthcare only covers drug trials. Is that right?**

No, it covers both. The Clinical Trial Protocol skill, a Claude Code skill in the Claude for Healthcare plugin, handles medical devices through the IDE pathway and drugs through the IND pathway. It uses the regulatory terminology appropriate to each, so a device protocol is written in IDE terms and a drug protocol in IND terms. Whether the intervention is a device or a drug is collected in the first step of its workflow, called Initialize. In either case the generated protocol is preliminary and does not constitute official FDA or IRB determination or approval.